**Q: We run the Claude Code action under our own bot account. Do I have to tell it who the bot is?**

A: Yes. The Claude Code GitHub Action has two inputs, `bot_id` and `bot_name`, that default to Claude's bot credentials. They spare the action from fetching user information from the API, which is what resolves the "403 Resource not accessible by integration" error. With the default claude[bot] you can leave both unset. For a custom bot, specify both: `bot_id` is the bot's GitHub user ID and `bot_name` is its username.

```yaml
- uses: anthropics/claude-code-action@v1
  with:
    anthropic_api_key: ${{ secrets.ANTHROPIC_API_KEY }}
    bot_id: "12345678" # Your bot's GitHub user ID
    bot_name: "my-bot" # Your bot's username
```